**Q: I run billing at a clinic. The prior-auth-review-skill in anthropics/healthcare is for offices like mine that submit prior authorization requests, right?**

No, it is built for the other side of the transaction. The `prior-auth-review-skill` in Anthropic's anthropics/healthcare repository names health insurance payer organizations as its target users, meaning the insurers that receive prior authorization requests from providers and decide on them. It lists three kinds of payer: Medicare Advantage, Commercial and Medicaid MCOs. Its work follows from that audience. The skill takes an incoming request, checks medical necessity against coverage policies, and proposes an authorization decision for the payer's professional to review and sign off.